ngrok is the tool the Zoom plugin's Team Chat webhook guide uses for local development, exposing a server running on a developer's machine through an HTTPS URL. The plugin is partner-built and published in Anthropic's knowledge-work-plugins repository. The guide installs ngrok with npm, exposes port 4000, and then has the HTTPS address, with the `/webhook` path, copied into Zoom Marketplace:

```bash
# Install ngrok
npm install -g ngrok

# Expose local server
ngrok http 4000

# Copy HTTPS URL to Zoom Marketplace
# Example: https://abc123.ngrok.io/webhook
```